Farid's pharmacy-stock assistant streams replies from Claude Sonnet 4.6 with adaptive thinking. He's adding a second tier on Claude Haiku 4.5, which needs a fixed reasoning allowance, and he has opened tickets for a second stream parser and a second cost calculation.

He can close both. Claude Haiku 4.5 has no adaptive thinking, so it uses extended thinking, the deprecated mode with thinking type `"enabled"` and `budget_tokens`. On Claude Platform, extended thinking's blocks, display, streaming, and billing follow the same rules as adaptive thinking's. The logic that Farid wrote for thinking blocks on one tier describes the other tier as well.

His assistant also calls stock-lookup tools. The rules for thinking with tool use apply to extended thinking too, so his Claude Haiku 4.5 tool loop has to follow them.